Amara runs IT for a design agency and wants every staff member's Claude Code to come with the agency's search server, an MCP (Model Context Protocol) server. She added it to a shared project settings file, and nobody received it.

The setting she used, `managedMcpServers`, is correct: it gives users remote HTTP or SSE servers alongside their own, on Claude Code v2.1.259 or later. The location is wrong. Claude Code reads the key only from an admin source, such as server-managed settings or a managed settings file. It ignores the key in user, project, and local settings files and in the per-user Windows registry (HKCU). Amara should move this block into `managed-settings.json` or server-managed settings:

```json
{
  "managedMcpServers": {
    "search": {
      "type": "http",
      "url": "https://search.example.com/mcp"
    }
  }
}
```

When provided servers go missing, placement in a user-editable location is among the first causes to check.